**Narrowing a Claude Code mod hook to one command or component**

An event handler in a Claude Code mod may care about a single slash command or a single part of the interface. Placing an object between the event name and the function in the `on` call restricts when the handler fires: `{ component: 'Spinner' }` ties a `ui.render` handler to spinner drawing, and `{ command: 'tally' }` limits a `command.run` handler to `/tally`. That filter object is called a matcher. Mods are available from Claude Code v2.1.287.

```javascript
// Fires only for /tally
on('command.run', { command: 'tally' }, async () => {
  return { text: 'Tally text' }
})
```